**Q: My teammate and I both got blocked in Claude Code this morning with "Your organization has disabled Claude subscription access". We figured we'd hit a usage limit. Is that it?**

No, usage limits have their own messages, such as `You've hit your weekly limit`. What you saw is an organization-level block, and Claude Code files those under authentication errors. The group includes `This organization has been disabled`, `Your ANTHROPIC_API_KEY belongs to a disabled organization`, `Your organization has disabled API key authentication`, `Your organization has disabled Claude subscription access` and `Claude Code has been disabled for your organization`. Each one names what was turned off: the organization itself, API key authentication, subscription access, or Claude Code as a whole.